**Laptop for development, CI pipeline for tests: which Claude Platform sign-in methods should I be weighing?**

Four methods are on the table, and Claude Platform's Authentication documentation compares them: CLI sign-in, Workload Identity Federation, App Attest and API keys.

Your two environments already point to two of them. For local development, signing in with the `ant` CLI is the recommended route:

```bash
ant auth login
```

For code that runs in CI, or on a server with an identity provider, set up Workload Identity Federation instead.

One caution for the laptop: after you sign in, the SDK and the CLI pick up your credentials automatically unless `ANTHROPIC_API_KEY` is set. Read the Authentication comparison to see how App Attest and API keys measure up against those two before you settle.